`web_search`, `web_fetch`, `code_execution` and `tool_search` are examples of server tools on Claude Platform. Anthropic's infrastructure runs them, so results reach the developer directly and the application doesn't handle execution. One exception applies. Claude can call several tools at once in a group of parallel tool calls, and if that group holds both a server tool and one of the developer's client tools (tools that run in the developer's application), the direct-result behavior doesn't apply.